"Why is the old tuning note back?" asks a piano technician using a service-history assistant. Yesterday the agent deleted an outdated note and wrote a new one, and then the developer shut the worker down cleanly mid-session. Today both notes are in the store.

This follows from how teardown works on a Claude Managed Agents (beta) self-hosted worker. When the worker is canceled while a session runs, it shuts that session down before exiting. If memory stores are attached, it also uploads new and changed files and removes the store directories from the host.

Teardown sends no deletions. A memory that the agent deleted remains in the store unless an earlier sync had already deleted it there. The new note was uploaded, but the removal of the old note had not synced yet, so it survived.